Every Monday, a consultant finds herself explaining to her coding assistant the same API quirk that they worked out together the week before. She wants lessons from one working session to carry into the next.

Twilio's Michael Carpenter designed the Feature Factory, his development system built with Claude Code, to learn as it goes. He told Anthropic that he used two mechanisms. First, he built hooks, pieces of automation set off by an event, that catch new learnings whenever an error occurs. Second, he built custom skills that capture domain knowledge from every session.

The two have different triggers: the hooks respond to errors, and the skills draw on each session. Carpenter calls this learning "the real leverage" of the system, beyond its pipeline of subagents for architecture, specs, tests, development, review and documentation.